An MCP error response is the protocol-level way for a server to fail a `tools/call` request in Model Context Protocol (MCP) version 2026-07-28. It should be used for errors in finding the tool, for an error indicating that the server does not support tool calls, and for any other exceptional conditions. These cases differ from errors that originate in the tool itself, which SHOULD be returned as a `CallToolResult` with `isError` set to true.